**Q: My understanding is that Genspark started with a fixed workflow graph and it struggled with unusual requests. Have I got that correct?**

Yes. Genspark's original architecture was a directed graph of predefined workflow nodes. That design took Genspark to millions of users, but it hit a ceiling. "It was too rigid," co-founder and CTO Kay Zhu said in Anthropic's customer story about the company. "It often broke on edge cases." The trouble appeared at both ends of the difficulty range. Simple questions were pushed through too many steps, while hard questions ran into walls that the workflow didn't know how to route around. Genspark later rewrote the product around an agent loop and launched the Super Agent in early 2025.